**When to retry a marketplace validation unchanged**

Some failures in a plugin marketplace validation report reflect a passing condition, and resending the same request later might work. In the Claude Enterprise Plugins API, eight report codes fall in this group. Four begin with the host prefix: `marketplace_host_rate_limited`, `marketplace_host_server_error`, `marketplace_host_timeout` and `marketplace_host_unreachable`. Three more are `marketplace_repo_access_denied`, `marketplace_sync_transient_fetch_budget_exhausted` and `marketplace_validate_network_error`. The eighth, `marketplace_validate_deadline_exceeded`, counts as transient in most cases only.